**Q: One of my MCP tools takes about five minutes, and Claude Code keeps shunting the call to the background partway through. Can I change when that happens?**

That is automatic backgrounding. An MCP tool call still running after 120000 milliseconds (2 minutes) moves to a background task by default. `CLAUDE_CODE_MCP_AUTO_BACKGROUND_MS`, available in Claude Code v2.1.212 or later, sets that elapsed time. This example raises it to ten minutes:

```bash
export CLAUDE_CODE_MCP_AUTO_BACKGROUND_MS=600000
claude
```

A value of `0` turns automatic backgrounding off altogether. It has a second effect in an interactive terminal session, where `0` also makes Claude wait for MCP tasks.